`org:admin` is the scope that an admin sign-in with Claude's `ant` CLI requests, and signing in with it requires the admin role. A usual sign-in works in one workspace, whereas an admin sign-in can make changes across the whole organization. Managing an organization through `ant`, such as with the organization commands for the Admin API, also requires the latest version of the CLI. One such command lists the organization's members:

```bash
ant organization:users list
```